An online bike shop's support agent can ask the shop's Go server to look up an order. The lookup works and the answer is sitting in a variable, but the developer has no idea how to hand it back so the agent can continue.

In Claude Managed Agents, a tool the application runs itself is a custom tool, and its output goes back as an event sent to the session. The Go SDK call is `client.Beta.Sessions.Events.Send`, in the beta namespace, with the `OfUserCustomToolResult` variant of the event union:

```go
_, err = client.Beta.Sessions.Events.Send(ctx, session.ID, anthropic.BetaSessionEventSendParams{
    Events: []anthropic.BetaManagedAgentsEventParamsUnion{{
        OfUserCustomToolResult: &anthropic.BetaManagedAgentsUserCustomToolResultEventParams{
            CustomToolUseID: "sevt_abc123",
            Content: []anthropic.BetaManagedAgentsUserCustomToolResultEventParamsContentUnion{{
                OfText: &anthropic.BetaManagedAgentsTextBlockParam{Text: "Order shipped on Tuesday."},
            }},
        },
    }},
})
if err != nil {
    panic(err)
}
```

`CustomToolUseID` names the `agent.custom_tool_use` event being answered, and `Content` holds the output. Before running the lookup, the server checks that event's `evaluated_permission`, confirming an `ask` first and never running or answering a `deny`.